A language-tutoring app greets every returning student as a stranger. Its developer has been pasting old lesson transcripts into each new request so that Claude knows which verb tenses the student struggles with, and those transcripts now crowd out the lesson itself.

The memory tool on Claude Platform fits this problem. It gives Claude a directory of memory files that outlast a single conversation, and Claude can create, read, update and delete those files. A short file on a student's weak spots can be written in one session, revised in the next, and removed once it stops being useful, so knowledge accumulates outside the context window.

To turn it on, the request includes this entry:

```python
tools=[{"type": "memory_20250818", "name": "memory"}]
```

The app also implements a handler that runs each file operation Claude requests. The tool works with all Claude 4 and later models.